**Office files and Claude Desktop's virtual machine**

Claude Desktop's virtual machine, which the app manages on each Windows device for Cowork (its agentic workspace) and Advanced file analysis in Chat, is needed for Office files. Without it, Claude can't read Word, Excel, or PowerPoint files that users attach in Chat. Chat can't preview such files either, so users open them in their own apps. In Claude for Government, this is the situation when **Claude Desktop home** is set to **Chat only**, for example.